`slack_channel_id` is an optional String argument of the `anthropic_beta_claude_tag_slack_channels` data source in the Anthropic Terraform provider. It narrows the result to one channel of the workspace given in `slack_workspace_id`. The value is Slack's identifier for the channel, as found in the channel object's `slack.channel_id`, and not the channel object's `id`. When the argument is set, the result holds that channel alone, or nothing if the channel is not set up.

```hcl
data "anthropic_beta_claude_tag_slack_channels" "example" {
  slack_workspace_id = "T0123ABCD"
  slack_channel_id   = "C0456EFGH"
}
```